`web_fetch` and `web_search` are the two web tools among the eight in `agent_toolset_20260401`, the built-in toolset of Claude Managed Agents. They can be disabled without touching the rest. Set `default_config.enabled` to `true`, which applies to all tools, and then give each web tool a `configs` entry with `enabled` set to `false`. The agent keeps `bash`, `read`, `write`, `edit`, `glob` and `grep`.

```json
{
  "type": "agent_toolset_20260401",
  "default_config": { "enabled": true },
  "configs": [
    { "name": "web_fetch", "enabled": false },
    { "name": "web_search", "enabled": false }
  ]
}
```